**Decision guide: where each piece of data goes in an eval hill-climbing directory**

The `/claude-api hillclimb` workflow improves a Claude-powered app over repeated eval rounds and keeps its data on disk. These are the common placement choices.

**A score.** Put it in the `grade` key of the `results.jsonl` row. A bool or a number suits a single result. For several metrics, use a dict such as `{"pass": 1, "quality": 7.2, "verbosity": 3.0}`.

**A judge's reasoning.** Use the optional `explanation` key beside `grade`, keyed by metric id. It is meant for judge-kind metrics.

**How a metric should be read.** Declare it in the `metrics` list of `_state.json`, the loop state and report config file. You can omit the list and let metrics be inferred from the union of grade keys. Write entries when you want to set a `kind` (`binary`, `judge`, `float`), a `label` or a direction:

```json
{"id": "verbosity", "kind": "float", "better": "lower"}
```

**An image, file or link that belongs with the prompt.** Add `attachments` to the row, as a list of `{kind: "image"|"file"|"url", ref, alt?}`. The report shows them with the prompt.

**Free-form details about a run.** The row's optional `meta` dict accepts anything and appears in the transcript header.

**The conversation.** Save it verbatim to `traces/<id>_rep<k>.json`, as a list of turns with `role` and `content` and optionally `thinking` and `name`. The role is `system`, `user`, `assistant`, `tool_call` or `tool_result`.